Finding a project's hookify rules means looking in its `.claude` directory for files whose names start with `hookify.` and end with `.local.md`. Names such as `hookify.console-log.local.md` and `hookify.require-tests.local.md` fit that shape. The `/hookify:list` command of the hookify plugin, published in Anthropic's claude-plugins-official GitHub repository, directs Claude to collect these files with the Glob tool, using the pattern `.claude/hookify.*.local.md`.